**Q: I left zoom enabled in my computer use setup, then asked "what's on the screen?" and got no zoom call, even though the sidebar text is tiny. What triggers it?**

The question you ask does. In Claude's computer use toolset, `computer_toolset_20260801`, the `zoom` action inspects one region at full resolution. It comes into play when the prompt asks about small text or specific UI elements that can't be read at the screenshot's default resolution. Typical cases are file names in a sidebar, tab titles, text in a status bar, line numbers and button labels.

Your prompt was about the screen as a whole. When zooming doesn't happen as expected, point at a particular region or element. For your case, try asking which file names appear in the sidebar.